**Watching an MCP server's own updates reach subscribers**

Some resources, such as a live feed, change without a client calling anything. The MCP Inspector can still show how evenly their notifications are delivered: it subscribes many sessions, listens for a set time, and times each delivery from the moment the earliest subscriber got that update. Read the figure as spread between subscribers, since absolute cost is not captured. Leaving the tool out of a `--load-subscribe` command gives this passive mode, shown here with 50 subscribers listening for 30 seconds:

```bash
mcp-inspector --cli https://example.com/mcp --method tools/call --load \
  --load-subscribe feed://live --load-subscribers 50 --load-duration 30
```